**Does Claude Code fetch before it creates a worktree?**

I'm on the default `"fresh"` base, where new worktrees branch from the remote's default branch. How up to date is that really? My SSH key has a passphrase and I never see a prompt.

Claude Code keeps `origin/HEAD` current by fetching the default branch, but it does so when the repository has gone unfetched for the last 24 hours. If that fetch fails or times out, the worktree starts from the ref already cached locally.

You see no prompt because this fetch never pauses for terminal input. Whenever git or ssh would request a password, a key passphrase, or confirmation of a new SSH host, Claude Code counts the fetch as failed and uses the cached ref.